The `mail.port` setting (`CMA_MAIL__PORT`) decides which port a self-hosted Claude Managed Agents server uses to reach its SMTP server for risk detection emails. Leave it out and the server uses `587`. Whatever port you choose, the connection is made with STARTTLS and in no other way, so the SMTP server must offer STARTTLS. The value `465` has a severe effect: with it, the Managed Agents server doesn't start.